**Where can Claude Mythos do compaction with preserved thinking?**

Three platforms list Claude Mythos 5.2 and Claude Mythos 5.1 for it: the Claude API, Claude Models on Google Cloud (Google managed), and Microsoft Foundry (hosted on Anthropic). On each, it is a beta capability of the Messages API that requires the `compact-2026-09-04` header, and it lets thinking blocks in turns kept after an API-written summary remain valid.

Neither Mythos version is listed for this feature on Amazon Bedrock, Claude Platform on AWS, or Microsoft Foundry (hosted on Azure). On those three you'd choose another listed model, such as Claude Opus 5.5, which all of them support.